`tunnel.connectTokenSecret` is the Helm value naming the Secret that holds an MCP tunnel's connect token. To store a new token while correcting a tunnel domain or ID in Claude Enterprise, first record the old name from this value. Next, create a new Secret:

```bash
(
  printf 'Connect token: '; read -rs TOKEN; echo
  [ -n "$TOKEN" ] && printf %s "$TOKEN" |
    kubectl -n mcp-tunnel create secret generic "tunnel-connect-$(date +%Y%m%d%H%M)" \
      --from-file=connect-token=/dev/stdin
)
```

`kubectl` prints the new Secret's name, which becomes the value of `tunnel.connectTokenSecret`. An install with another name uses it in place of `mcp-tunnel`.